**Splitting a report into independent pieces**

Before any embedding is generated, a document used for Retrieval-Augmented Generation (RAG) is loaded and divided into pieces that can each be handled separately. In Claude Academy's "Claude with Amazon Bedrock" course, the dividing lines follow the report's logical sections, and this work is the first of five RAG steps. The Python code opens the report, reads its text, and hands it to `chunk_by_section`:

```python
with open("./report.md", "r") as f:
    text = f.read()

chunks = chunk_by_section(text)
```